One of Tomás's two test clients signs in to his warehouse-stock server without complaint. The other gives up before a login page ever opens, and he suspects the second client is broken.

His server is an HTTP MCP server protected by OAuth, and the cause may be in the authorization server metadata, the document that lists the authorization server's endpoints and capabilities. The example servers in the MCP authorization guide call its address `METADATA_URL`. Tomás should open that URL and check that it contains `code_challenge_methods_supported`. Some MCP clients work without the field, and others refuse to connect.

When a client refuses to start the OAuth flow, there is a second thing to check: the metadata's `issuer` must match the MCP server's Protected Resource Metadata (PRM) document, which names the server's URL and issuer.